# Design note: three numeric limits on Claude API tools

An agent built on the Claude API beta Messages endpoint (`POST /v1/messages`) might view files, search the web and fetch pages. Each of those tools has a numeric limit, and the three limits count different things.

`max_characters` belongs to the text editor tool version `text_editor_20250728`, whose name is `str_replace_based_edit_tool`. It counts characters and sets the most that will be displayed when a file is viewed. Leaving it out means that the full file is displayed, so an agent that may open very long files has a reason to set it.

`max_content_tokens` belongs to the web fetch tool `web_fetch_20250910`. It counts tokens, specifically those used by including a web page's text content in the context. Two cautions apply: the limit is approximate, and binary content such as PDFs is not subject to it. A design should not treat this number as an exact ceiling or rely on it when the fetched document is a PDF.

`max_uses` on the web search tool `web_search_20250305` counts uses rather than size. It is the maximum number of times that the tool can be used in the API request.

All three fields are optional, and each has a minimum of 1. The values below are illustrative choices:

```json
[
  {
    "type": "text_editor_20250728",
    "name": "str_replace_based_edit_tool",
    "max_characters": 10000
  },
  {
    "type": "web_fetch_20250910",
    "name": "web_fetch",
    "max_content_tokens": 5000
  },
  {
    "type": "web_search_20250305",
    "name": "web_search",
    "max_uses": 4
  }
]
```